**Briefing: what Configure receives, and what to keep out of it**

*Subject.* Configure Memory is a plugin in the Claude marketplace on claude.com, presented in its listing as "Portable memory you own, across your AI assistants." Configure is a single memory that accompanies a user from one AI assistant to another, and the user's saved items make up a Configure profile.

*What reaches Configure.* The listing states that Configure gets only what the plugin's actions send. It names three kinds of data:

- the facts the user asks Claude to save
- the words Claude searches for
- the memories the user asks it to delete

*What does not reach it.* By the listing's account, Configure never receives the user's conversations, and it never receives Claude's own memory.

*What users are told not to store.* The listing warns that several categories belong outside the profile: passwords, payment details, health details, government IDs and other people's private information. Since a fact that Claude is asked to save is one of the things sent to Configure, the warning bears on what a user tells Claude to remember.

*Where the controls are.* At configure.dev, a user can see anything in the profile, edit it or delete it. Disconnecting Claude is done on the same site.